A need for the full set of API features, or for a model that has not yet reached Azure, points a customer toward the "hosted on Anthropic" option, by Anthropic's advice. A need to stay inside an Azure environment, using Azure authentication, billing, governance and a US data zone, points toward "hosted on Azure" instead. These are the criteria Anthropic offers for choosing how to run Claude in Microsoft Foundry.